**One chat, two clocks: a timeline in the Compliance API**

Follow a single claude.ai chat in a Claude Enterprise organization to see how the Compliance API treats events and content differently. The Activity Feed is the Compliance API's log of who did what and when.

*February.* The Compliance API is not yet enabled. A user signs in and uploads a file. Neither action will ever show up in the Activity Feed, because recording starts at first enablement and nothing earlier is backfilled. Access Transparency events are the exception: if the organization is enrolled in Access Transparency, those events are recorded even with the Compliance API off, so the feed may hold some from February.

*March 3.* The primary owner enables the Compliance API.

*March 4, 14:00.* The user creates a chat. Within 1 minute, the chat creation event can be queried. The event establishes that a chat was created, by whom and at what time. It holds neither the prompt nor the model's reply. The same limit applies to the feed's other entries, such as authentication, file uploads, project changes and administrative actions.

*March 5.* An administrator wants to read the exchange. That takes the chat, message and file endpoints, called with a Compliance Access Key that carries the `read:compliance_user_data` scope.

*Later.* Two separate clocks now run. The Activity Feed holds organization activity for 6 years. The chat's content, like file and project content, obeys the retention rules that the organization configured, which are indefinite by default, and a user who deletes it removes it sooner. Shortening the content retention policy does not shorten the feed's 6 years, since the two are independent.